Asking a user to type an API key into a form rendered by an MCP client is insecure, according to Model Context Protocol proposal SEP-1036 (created 2025-07-22). The reason is that credentials, including API keys and passwords, must never travel through intermediary systems. The in-band, structured request behind such a form is elicitation as defined in the 2025-06-18 MCP specification, and it was provided for non-sensitive information. For secrets, the proposal adds URL mode elicitation, which sends the user to a trusted URL in the browser and bypasses the client.